**Q: Total beginner, sorry. The code I was handed has `"speed": "fast"` in it. Is that safe to keep when I switch the model to Claude Opus 5.6?**

A: Only where fast mode is available for your request. That line asks for fast mode, and if Claude Opus 5.6 doesn't have fast mode for the request you send, `speed: "fast"` returns an error. Code written for Claude Opus 5.5, Claude Opus 5 or Claude Opus 4.6 is where this comes up.

Check availability before you change the model ID. Claude Opus 5.6 has fast mode on Claude Models on Google Cloud (Anthropic managed) and on Claude Models on Google Cloud (Google managed). To run at standard speed in the Messages API, remove `speed`, along with the `fast-mode-2026-02-01` beta header if you send it.